**Handling `idp_hint=claude` with a direct redirect**

A request carrying `idp_hint=claude` tells an MCP connector's authorization server that the person chose to sign in with Claude, a beta option for remote connectors with a Verified listing. The server can respond by redirecting the person straight to Claude's approval page, which shows the OAuth app's name and the details that the app asks for. Building a dedicated page for these requests is optional. The Claude button on the regular login page remains required either way.